The curriculum-terminology check in the `k12-lesson-plan-creation` skill applies when a teacher has not confirmed using Illustrative Mathematics (IM). Before proceeding, Claude scans its working notes and removes any mention of "Illustrative Mathematics," "IM," any MLR name (MLR 1–8), "Compare and Connect," "Stronger and Clearer Each Time," or any IM lesson or activity title. The skill's reason is that such a teacher must not receive IM-specific terminology in the lesson or in chat, the same rule as the Copyright guardrail in its SKILL.md.